A developer working locally with Claude Managed Agents in Go can keep the API key out of the code entirely. Any of three things in the environment will authenticate the program: the `ANTHROPIC_API_KEY` variable, the `ANTHROPIC_AUTH_TOKEN` variable, or a login profile from running `ant auth login`. Relying on these is preferred over writing a key into a file of Go code. The Anthropic Go SDK picks them up when the constructor `anthropic.NewClient` receives no options:

```go
client := anthropic.NewClient()
ctx := context.Background()
```